**Q: How do I declare a required string argument for a C# tool, and where does the code that runs it live?**

Both sit in a `BetaRunnableTool`, the tool type for the Claude C# SDK's tool runner (beta). Its `Definition` is a `BetaTool` whose `InputSchema` maps property names to `JsonElement` schemas, with mandatory names under `Required`. The async `Run` delegate holds the logic:

```csharp
var getWeatherTool = new BetaRunnableTool
{
    Name = "get_weather",
    Definition = new BetaTool
    {
        Name = "get_weather",
        Description = "Get the current weather in a given location.",
        InputSchema = new InputSchema
        {
            Properties = new Dictionary<string, JsonElement>
            {
                ["location"] = JsonSerializer.SerializeToElement(new { type = "string" }),
            },
            Required = ["location"],
        },
    },
    Run = async (toolUse, cancellationToken) =>
        await CallExternalWeatherService(toolUse.Input["location"].GetString()!, cancellationToken),
};

var runner = client.Beta.Messages.ToolRunner(messageCreateParams, [getWeatherTool]);
Console.WriteLine(await runner.RunUntilDoneAsync());
```

Tools are the second argument to `ToolRunner`, after your `MessageCreateParams`, and `RunUntilDoneAsync()` drives the loop to the end.